**`ended with exit code`**

`ended with exit code` in a `sessionStatusLine` entry of `main.log` reports the exit code of the status line program in Claude Desktop on third-party (3P). That program prints the line of organization text shown above the message box in the Claude and Code tabs. Any code other than 0 hides the line, and this holds even when the program printed one before exiting. The user sees no error, and the next successful run brings the line back.